Containers or pods can keep running after you pause an agent on a self-hosted Claude Managed Agents server, and you should look at them directly to see what remains active. The server's report reflects its own records of the agent's own sessions and nothing wider. That is the full meaning of the `paused` status, and some work can carry on outside it.